**I'm new to Claude Tag, and I assumed Claude gets handed our API keys inside its sandbox so that it can call our tools. Is that how it works?**

No, Claude Tag adds credentials at a different point. A network layer called Agent Proxy injects them into Claude's outbound requests. When Claude sends a request from its sandbox, Agent Proxy checks it against the rules that an admin set, which are the match conditions deciding which requests a credential can be attached to. If the request matches, Agent Proxy adds the credential at the network boundary, outside the sandbox. A request that nothing allows (no rule, no domain entry, no environment network access setting) is blocked.